The Model Context Protocol (MCP), according to Anthropic, allows large language models to go beyond chat and perform real-world tasks. Anthropic's October 31, 2025 explainer gives three examples: reading an email thread and sending a reply, accessing a codebase and deploying an update, and reviewing a design brief and generating a first draft. MCP is the open standard that connects models with the external systems involved.